A team building a fitness app follows a house style in which identifiers end in `Id`: `userId`, `workoutId`, `coachId`. When a developer adds bulk generation of workout descriptions with Claude, habit makes him label each request `customId`.

That spelling is a mistake in the Claude PHP SDK. With the Message Batches API, which submits many message requests together, each entry's ID key must be `customID` or `custom_id`. The key `customId` is sent exactly as typed, so the request leaves with no `custom_id` at all.

```php
$batch = $client->messages->batches->create(requests: [
    // Correct
    ['customID' => 'workout-7', 'params' => [...]],
    ['custom_id' => 'workout-8', 'params' => [...]],
    // Wrong: the request has no custom_id
    // ['customId' => 'workout-9', 'params' => [...]],
]);
```

The ID matters later, because batch results arrive in any order and are matched on it. On a result entry the property is `$entry->customID`.